**Why matching on Claude's wording is unreliable**

Code that searches a response for an opening such as "I'll help you check" depends on phrasing that may differ next time. When a model such as Claude Sonnet 5.6 explains itself ahead of a tool call in the Messages API, both the words and the approach can vary. The explanation is ordinary assistant-generated text, delivered in a `text` content block, and it should be handled the same way as other assistant text. To learn whether a tool was called, check for a `tool_use` block instead of parsing the prose.